Getting from policy prose to an explained verdict on new content takes four calls in the Claude Cookbook's Python content moderation notebook. The policy becomes a ruleset, the ruleset is checked for errors, the submission becomes typed fields, and the rule engine decides without calling a model. In order, the notebook's helpers are `compile_policies`, `validate_document`, `extract_fields` and `evaluate`, with `v.explain()` showing the reasoning. Here `load_domain` reads a domain's data files into a dictionary.

```python
dom = load_domain("product_listings")
doc, attempts_ = compile_policies(dom["policies"], dom["schema"], dom["context"])
assert not validate_document(doc, dom["schema"], dom["context"])
s = dom["samples"][1]
f = extract_fields(s["submission"], dom["schema"], doc.get("derived_fields", {}))
v = evaluate(doc["rules"], f, s["context"])
print(v.explain())
```